**Claude inside a growing company: the case of Pelanor**

A software company can use an AI model in two places, inside the product it sells and in the daily work of its staff. Pelanor, which makes a FinOps platform for understanding cloud spending, did both with Claude, according to Anthropic's case study of the company.

Within the product, Claude serves as what the case study calls the reasoning engine. Pelanor first chose Claude 3 Opus and did not stop at that version. It went on adopting Anthropic's most advanced releases, including Claude 4 Opus, in order to stay ahead as the platform scaled.

The scaling was rapid. Over six months Pelanor's customer count rose tenfold, from 5 to 50. The customers included enterprises, government agencies and public companies. In the case study's telling, the growth was fueled by a shift from static dashboards to intelligent analysis.

On the internal side, the team integrated Claude throughout its operations, and the case study names two Anthropic products. Claude.ai was in use across the whole organization from launch. Claude Code spread through a narrower group, the development team, where the case study reports universal adoption within days of its release.

The case study's phrase for the relationship is that the partnership "has been foundational to Pelanor's growth," and it expected Claude to become even more critical as Pelanor continued to scale.